**`allow_mcp_servers` in Claude Managed Agents**

`allow_mcp_servers` applies to a Claude Managed Agents environment (the sandbox config) that uses `limited` networking. It matters when the agent declares MCP servers, which connect it to third-party services such as GitHub or Linear.

```yaml
allow_mcp_servers: true
```

The alternative is to put every MCP server domain in `allowed_hosts`. With neither in place, creating a session fails with a 400 error, and the error names the hosts that were blocked.